Thirty minutes by default and 2 hours at most: those are the time limits that Claude Code 2.1.285 placed on shell commands running in the background. Once a command reaches its limit, it is stopped and Claude receives a notification. The rule covers Bash and PowerShell, and the limit comes from the `timeout` given together with `run_in_background`.